**Same org for PHI and EFS, just in different workspaces?**

No, split at the organization level. Enterprise Frontier Safeguards (EFS, in beta) is not a HIPAA-eligible service, and your Business Associate Agreement (BAA) doesn't cover it. Protected health information (PHI) must never be sent to a workspace that uses EFS.

Separate workspaces don't solve the problem, because the restriction also applies to the whole organization: one that has HIPAA readiness turned on can't get EFS. On Claude Models on Google Cloud (Anthropic managed), the layout is therefore two organizations. One gets EFS and receives no PHI. The other has HIPAA readiness turned on and carries the PHI workloads.